An engineer supports factory inspectors who join video calls from an office and want to aim the camera on the shop floor themselves. In testing, her request for one participant's camera object comes back empty, and she wants to know what that means.

In the Zoom Meeting SDK, `IMeetingCameraHelper` controls the PTZ (Pan-Tilt-Zoom) cameras of remote participants, but only of participants who have granted permission. The helper is obtained for one specific user by passing that user's ID to the video controller. According to the Zoom plugin's Windows Meeting SDK guide, a null result means that the user doesn't exist or doesn't have a controllable camera, so she should check both the ID and the shop-floor hardware.

```cpp
IMeetingVideoController* videoCtrl = meetingService->GetMeetingVideoController();
if (!videoCtrl) return;

unsigned int targetUserId = 12345;
IMeetingCameraHelper* cameraHelper = videoCtrl->GetMeetingCameraHelper(targetUserId);
if (!cameraHelper) {
    // User doesn't exist or doesn't have controllable camera
    return;
}
```